**Q: So MagicSchool's safety moderation is a separate crisis app that students open when they need help, right?**

No. Keanon O'Keefe, MagicSchool's Senior Product Manager for AI Trust, Safety, and Quality, said the safety moderation layer was rolled out as part of the existing interface, "with better signals and responses for crisis, not a separate, bespoke tool for students." According to O'Keefe, the K-12 AI platform uses Claude to power its student-facing AI experiences. These include, but are not limited to, tutoring tools, study tools and chatbots, and he said they account for millions of student interactions a month. The moderation layer was added within the interface that students were already using.